**When Claude Desktop needs a fixed loopback port**

Whether a fixed local port is needed for Claude Desktop's PKCE sign-in to a bootstrap server (the hosted endpoint that supplies per-user configuration) comes down to the provider. Okta needs one: a **Native** application registers something like `http://127.0.0.1:53180/callback`, and the same number goes into the app's **Redirect port** field. Microsoft Entra ID allows any local port, so `http://127.0.0.1/callback` is registered under **Mobile and desktop applications** and **Redirect port** stays blank. Any other OIDC provider also gets `http://127.0.0.1/callback`, with **Redirect port** filled in only when that provider enforces an exact port match.